Setting `serve` to `false` in the `console` section of the settings file disables the console, the webpage that a self-hosted Claude Managed Agents server serves by default.

```yaml
console:
  serve: false
```

When the file already contains a `console` section, put the `serve: false` line inside it. When it doesn't, add the whole section as shown. Restart your servers after saving the change so that they stop serving the console.